**Five variables in, one key left behind**

A self-hosted Claude Managed Agents (beta) sandbox can authenticate without the environment key, using the secret from its work item. So a launcher should pass exactly `ANTHROPIC_WORK_SECRET`, `ANTHROPIC_BASE_URL`, `ANTHROPIC_ENVIRONMENT_ID`, `ANTHROPIC_WORK_ID`, and `ANTHROPIC_SESSION_ID`. Forwarding the launching script's entire environment would also hand over `ANTHROPIC_ENVIRONMENT_KEY`, which the poller sets there and which the agent's commands could then read. The example spawn script avoids that by listing each variable with an `-e` flag on `docker run --rm`, and any replacement command should carry the same list.